Some users of a Claude Code mod that draws pictures will see only a dimmed description. This happens in unsupported terminals, inside GNU screen in any terminal, in background sessions whatever terminal they're attached from, and inside tmux when a drawing requirement isn't met, among other cases. For those users the description is all they get, so the mod author should make it understandable without the picture. That description is the `alt` text of the `Image` element, which draws PNGs or raw pixels.